Interest Groups (IGs) are the Model Context Protocol (MCP) groups for discussion and knowledge-sharing. Under SEP-2149 (Final, created 2025-01-15), they primarily operate with Observers, Participants and Facilitators, typically work by rough consensus, and do not make binding decisions. They produce recommendations, problem statements and use cases. An IG may adopt the WG Member tier if its work warrants formal decision-making, but it is not required to. An IG that adopts the tier may use the Working Group decision process for its internal decisions.